A department head at a publishing house asks the owner of their Claude Enterprise organization a pointed question: if one editor uploads a booby-trapped manuscript and Claude follows its hidden instructions, how much could get out?

With code execution and file creation, Claude can only be tricked into leaking data it has access to in that conversation. That access comes through four routes: the individual user's prompt, project, artifacts or activated connections. To size the exposure, the owner looks at what that editor has made reachable by those routes.

Artifacts deserve attention. When they are enabled, Claude can read the artifacts a user can open and save to many of them, including shared and public ones. Turning Allow network egress off stops sandbox code from sending data out, but connectors and artifacts still can, so their settings need separate evaluation.